**Q: I pull tool call arguments out with some hand-written string matching. It worked on Claude Sonnet 4. Will Claude Sonnet 5.6 break it?**

It could, in two ways. Claude Sonnet 5.6 can escape tool call arguments differently from Claude Sonnet 4.5, Claude Sonnet 4 and Claude Haiku 4.5, so read the arguments with a standard JSON parser in place of custom matching on the raw text. Coming from Claude Sonnet 4 specifically, there is a second difference: string values in tool input retain their trailing newlines on Claude Sonnet 5.6. Review any code that depends on an exact match, since a value ending in a newline won't equal the same value without it.